A sixth-grade teacher would like students to see for themselves how their ideas moved during a single class. The grades 6–8 science structure of Anthropic's `k12-lesson-plan-creation` skill links the start and end of the lesson for this. In the Launch Phenomenon (5–10 minutes), the teacher presents a specific, complex observable event, posts the unit driving question and connects to the storyline: "We've been trying to explain ___. Last lesson we figured out ___. Here's something new that our model needs to be able to explain." Students write a brief initial explanation before investigating. In the five-minute Formative Check, they compare that opening quick-write with their revised explanation and answer: "What changed in your thinking? What specific evidence caused that change?"